**What does contenta-cad run to do its conversions?**

It uses `cadconvert`, the command-line interface (CLI) of 3D CAD Converter. The contenta-cad component belongs to the 3D CAD Converter plugin in the Claude marketplace, and its description there opens with this sentence: "Convert 3D CAD and mesh files with the 3D CAD Converter CLI (cadconvert)." Both CAD files and mesh files are therefore within its stated scope. The two names refer to different things: contenta-cad is the plugin component, while `cadconvert` is the command-line tool that the component converts files with. The plugin also includes a second component, Cad Converter, which runs on your computer.